Claude for Education is one of Anthropic's commercial products. A person who has a Claude for Education account holds it through their university, and the account is associated with that university's Claude for Education partnership. Claude for Work and the Anthropic API are other examples of Anthropic's commercial products. Claude Free, Pro and Max belong to a separate category, consumer products, and that category also covers accounts on those plans when they use Claude Code.